Two conditions must hold together before zero data retention (ZDR) eligibility applies to Claude's beta agent product. The deployment has to be self-hosted, with sandboxes on the developer's own infrastructure, and it has to be under Legacy ZDR. A cloud sandbox, which comes from an environment with `type: cloud`, misses the first condition and is therefore not eligible. The one qualifying case is named self-hosted Managed Agents under Legacy ZDR, and the rest of Claude Managed Agents falls outside it.